**Q: We've got an internal CLI tool that fetches credentials for our LLM gateway. Can Claude Desktop reuse it instead of us pasting in a key?**

That's the job of a credential helper. In Claude Desktop on third-party (3P), the helper, set as `inferenceCredentialHelper`, is an executable that prints the gateway credential to stdout at runtime. It's meant for organizations like yours that already have tooling that obtains a gateway credential. So your executable has to write the credential to stdout when it runs. In the in-app configuration window, set **Credential kind** to **Helper script** and enter the absolute path to the executable in the **Helper script** field.